Keeping Claude fast while giving it specialized expertise depends on loading little and loading it selectively. During a task, Claude looks through the skill folders available to it, leaves the irrelevant ones untouched, and pulls in only the minimal information and files from one that matches. This is how Anthropic's Agent Skills work, where each skill is a folder holding instructions, scripts, and resources.